An operations engineer notices that their organization's Claude API account has a cap on monthly cost and separate caps on requests and tokens per minute, and asks what ties them together. These caps, the spend limit and the rate limits, are organized under one grouping. That grouping is the organization's usage tier, which is assigned automatically and always includes both the monthly limit and the per-minute limits.